Vague escalations get deprioritized, so a support issue sent to engineering, product or leadership should always have its impact quantified. That can mean stating how many customers are affected or how long the problem has been going on. The advice, along with the warning about vagueness, is the first of seven best practices in the customer-escalation skill, part of Anthropic's customer-support plugin.